**What should my production ticket router do if Claude declines to classify a ticket? Right now I run my regexes on whatever comes back.**

Check for a refusal first, and stop if you find one. When Claude declines a request, the Claude API response has `stop_reason` set to `"refusal"`, and such a response has no complete text to parse. In Python, put this right after `client.messages.create()` returns `message`, ahead of any extraction:

```python
if message.stop_reason == "refusal":
    raise RuntimeError("Claude declined to classify this ticket.")
```

Anthropic's deployed version of the ticket classifier, which calls Claude Haiku 5.5, follows this order: send the request, raise on a refusal, and only then read the text and extract the `<summary>` and `<intent>` values.